**Error came back before any generation: is my schema broken?**

*I sent a request with a `json_schema` format in `output_config` and got a 529. Another time it was a 429. Claude produced nothing. Should I start rewriting the schema?*

Retry later before you change anything. With structured outputs, the Claude API compiles your JSON output schema, and it can return a 429 or 529 error during that compilation, before Claude runs. That timing fits a request that produced no output. For these two errors, the fix is to send the request again after some time.

A schema that the API rejects looks different: that comes back as a 400 error, and you fix it by removing unsupported features and any nonstandard keyword that the error names.